Ambitious work in coding, science and enterprise workflows is the stated focus of two Fable models in the Claude Messages API. The one built for the most ambitious work in coding, enterprise workflows and the sciences is `claude-fable-5-2`. Frontier intelligence for ambitious tasks across coding, scientific discovery and enterprise workflows describes `claude-fable-5-1`. The hardest knowledge work and coding problems are the target of a third, labeled the next generation of intelligence, whose `model` value is `claude-fable-5`.

```json
{
  "max_tokens": 512,
  "messages": [{"role": "user", "content": "Hello there."}],
  "model": "claude-fable-5-1"
}
```